**Q: Puzzled here. My Java agent on Claude Opus 5.6 stops partway through big refactors, yet the visible output is nowhere near my `maxTokens` value. Where did the budget go?**

Probably to thinking. With Claude Opus 5.6, thinking counts toward the token limit even when it isn't returned to you. The text you can see is therefore only part of what the limit covers, and a long agentic turn can reach the cap while the visible output still looks short.

For agentic coding, the recommended value is 128,000, with the response streamed. A lower limit can cut off a long turn.

The parameter is `max_tokens` in the Claude API. The Java and PHP SDKs call it `maxTokens`, and the C# and Go SDKs call it `MaxTokens`.